The team behind a recipe-localization service is rehearsing the step where a customer agrees to pay for Claude usage from its own organization. They have a second Claude organization of their own to play the customer, and a teammate has volunteered to click approve. The app isn't live yet.

For Linked billing, in beta on the Claude API, that teammate is the test user, and two conditions apply. First, the person needs the Admin or Billing role in the test customer's organization, the second organization that stands in for a customer. Second, until the OAuth app is live, only people on its **Test users** list can link it. The team therefore adds the teammate's Claude email address to that list and confirms the role in the second organization before running the approval.